**`ReActAgent.from_tools` and `agent.chat`**

`ReActAgent`, imported from `llama_index.core.agent`, is the LlamaIndex agent class in the Claude Cookbook's ReAct agent tutorial (March 2024, Python). Its `from_tools` method takes a list of tools, an `llm` and `verbose=True`. Calling `agent.chat` with a question returns a response object, and `response.response` holds the final answer text. This example uses Claude Opus 5.5 and two calculator tools.

```python
from llama_index.core.agent import ReActAgent
from llama_index.core.tools import FunctionTool
from llama_index.llms.anthropic import Anthropic

def multiply(a: int, b: int) -> int:
    """Multiply two integers and returns the result integer"""
    return a * b

def add(a: int, b: int) -> int:
    """Add two integers and returns the result integer"""
    return a + b

add_tool = FunctionTool.from_defaults(fn=add)
multiply_tool = FunctionTool.from_defaults(fn=multiply)
llm = Anthropic(model="claude-opus-5-5")

agent = ReActAgent.from_tools([multiply_tool, add_tool], llm=llm, verbose=True)
response = agent.chat("What is 20+(2*4)? Calculate step by step ")
print(response.response)
```